Inkbox does not act unprompted, according to its Claude marketplace listing. The assistant acts only when the user asks it to. The listing names three things that Inkbox does not do: it does not watch the inbox in the background, it does not wake the model, and it does not send anything on its own.